# Memo to a new teammate: why our chat history code never splices in its own summary

Welcome to the Claude integration. One rule here surprises newcomers, so here is the reasoning.

We send thinking blocks back to Claude Fable 5.1 (`claude-fable-5-1`), a model with preserved thinking. Such a model runs a prefix check, comparing each returned thinking block with the conversation that produced it. If we write a recap ourselves and place recent turns behind it, the thinking in those turns fails the check, because the messages it originally followed are gone and our text sits in their place. Turning on-demand compaction off changes nothing. The rule applies wherever the prefix check runs.

A summary written by the Claude API through compaction (beta, header `compact-2026-09-04`) is treated differently. The check accepts that swap, so whenever the reasoning in recent turns matters, we ask the API to summarize. The thinking then stays valid as long as every compaction since it was produced ran on a preserved-thinking model, the kept turns directly follow the summarized messages unchanged, and `system` and `tools` stay the same.

Three other patterns fail just as a homemade summary does, so flag them in review:

- Keeping turns by pausing after compaction at a token threshold.
- Keeping turns Claude produced while our own code was summarizing in the background.
- Keeping turns that follow a cut, where older messages were simply removed.

One homemade pattern is safe. Put our summary and the next instruction into one user message and send nothing else. That request carries no earlier thinking, so nothing can mismatch, and whatever thinking Claude produces afterward is valid.